**`view` in the sample `memory_20250818` handler**

`view` is the read command of the Claude API's `memory_20250818` tool. In the Claude Cookbook's Python handler, its path defaults to `/memories`. For a directory it lists the entries or reports that the directory is empty, and for a file it returns the contents with line numbers:

```python
if p.is_dir():
    entries = sorted(p.iterdir())
    if not entries:
        return "(empty directory)"
    return "\n".join((f"{e.name}/" if e.is_dir() else e.name) for e in entries)
content = p.read_text()
lines = content.split("\n")
return "\n".join(f"{i + 1:4d}\t{line}" for i, line in enumerate(lines))
```